**Whose permissions does Claude use in Robin (Workplace)?**

Yours, as the signed-in user. According to the Robin (Workplace) listing in the Claude marketplace, Claude acts as the signed-in user, staying within that user's Robin permissions and the organization's booking policies. In practice, the permissions Robin already defines shape what Claude can do on your behalf. Booking a desk for a colleague needs delegate permission, for instance, and the workplace planning features (stack planning and scenario planning) are for teams with Robin's planning permissions.